Two kinds of tool access exist around Claude Tag, the Team and Enterprise product that puts Claude in Slack, and ownership tells them apart. A tool that sits on your personal claude.ai account, stays private to you, and serves your one-to-one direct messages with Claude Tag is called a connector. A sign-in that belongs to Claude Tag itself, is shared by a workspace or a channel, and logs each action under Claude Tag's name so it can be audited and revoked is called a connection. Connections are added on the Claude Tag admin page.